Exploring a codebase, designing an architecture and reviewing quality are separate jobs, and one Claude marketplace plugin gives each to its own specialized agent. Exploration goes to code-explorer, design goes to code-architect, and review goes to code-reviewer. All three agents are deployed by the plugin called Feature Dev.